If users could mistake a partner's agent application for something Anthropic makes, the design needs another look. The resemblance might be to Claude Cowork, to Claude Code or to a different Anthropic product, and each case is to be avoided. Products integrating Claude Managed Agents, which is in beta, should present the partner's brand. When it is unclear whether a design complies with the branding guidelines, the place to ask is https://www.anthropic.com/contact-sales, the contact page of the Anthropic sales team.